**Unconfirmed owner or network setting**

"Unconfirmed owner or network setting" is one case in which Claude Code asks before its Artifact tool reads an artifact, a live page published to claude.ai. It arises when Claude Code can't confirm who made the artifact, or can't confirm a cloud session's network setting. Your approval covers that one request and no more. In auto mode, the classifier can approve or block the read rather than putting the question to you.